A skipped optional property is not a failure in structured outputs on Claude Mythos Preview or models numbered 5.5 and lower. Take this JSON schema, where optional `notes` precedes the required fields:

```json
{
  "type": "object",
  "properties": {
    "notes": { "type": "string" },
    "name": { "type": "string" },
    "email": { "type": "string" },
    "age": { "type": "integer" }
  },
  "required": ["name", "email"],
  "additionalProperties": false
}
```

These models write properties in listed order and can't go back. If Claude begins the object at `name`, `notes` can no longer appear, even when the input holds a value for it. The request succeeds anyway.